`client.messages.batches.results(message_batch_id)` fetches the results of a message batch in the Anthropic Python SDK. It sends GET `/v1/messages/batches/{message_batch_id}/results`, and its return type is `JSONLDecoder[MessageBatchIndividualResponse]`. By comparison, `client.messages.batches.retrieve(message_batch_id)` uses the path without `/results` and returns a `MessageBatch`.

```python
results = client.messages.batches.results(message_batch_id)
# -> JSONLDecoder[MessageBatchIndividualResponse]
```